# Troubleshooting: Claude Code says your model "isn't recognized"

**Symptom.** A Claude Code session starts with a warning like this:

```text
⚠ Model "my-gateway-opus" isn't recognized · context assumed to be 1m tokens · ...
```

**Cause.** Claude Code doesn't know the session's model ID, here a gateway name, so it assumes a context window and auto-compacts the conversation to fit that assumed size.

**First check.** Compare the window in the warning with the model's real window. If they match, nothing needs correcting. If they differ, use the fix that fits your case.

1. **The model is newer than your Claude Code version.** Run `claude update` in your shell. If the updated version recognizes the ID, no other configuration is needed.
2. **The ID is your gateway's or provider's name for a model Claude Code knows.** Add a `modelOverrides` entry that maps the Anthropic model ID to yours, such as `"claude-opus-4-8": "my-gateway-opus"`. A `modelPicker` row that lists your ID with `behavesAs` set to that model also works.
3. **The model has a 1M window.** Append `[1m]` to the ID where you set the model:

   ```bash
   claude --model 'my-gateway-opus[1m]'
   ```

   If you turned off 1M context, the suffix makes no difference to the window.
4. **The model has some other window.** Set `CLAUDE_CODE_MAX_CONTEXT_TOKENS` to the size in tokens in the environment that starts Claude Code, such as `CLAUDE_CODE_MAX_CONTEXT_TOKENS=400000`. It takes effect on its own for an unrecognized ID that doesn't start with `claude-` and has no `[1m]` suffix. Other IDs follow separate rules, depending on whether they contain `[1m]` or resolve to a recognized model.

**Confirming the fix.** The warning stops appearing at session start on that ID once Claude Code recognizes it or uses the window you supplied.